Four requests land in an HR business partner's inbox on the same Monday. The CEO wants a current count of staff. The head of sales suspects her team loses people faster than others. A committee needs figures on who is represented at each level. The COO wonders whether some managers have too many reports and who might leave.

All four match the tasks that the people-report skill, in Anthropic's human-resources plugin from the knowledge-work-plugins repository, is meant for. Its description says to use it "when pulling a headcount snapshot for leadership, analyzing turnover trends by team, preparing diversity representation metrics, or assessing span of control and flight risk across the org." Span of control means how many people report to a manager, and flight risk means the chance that someone leaves. She runs `/people-report` with the matching report type for each request.